Porting vault code for Claude Managed Agents (beta) between languages means respelling the call that checks a stored MCP OAuth credential after a failed refresh. Python and Rust write it in snake case, TypeScript, Java and PHP begin it in lowercase camel case, C# capitalizes only the first letter of "Mcp", and Go capitalizes the whole acronym. The full calls look like this:

```
Python:     client.beta.vaults.credentials.mcp_oauth_validate(...)
Rust:       client.beta().vaults().credentials().mcp_oauth_validate(...)
TypeScript: client.beta.vaults.credentials.mcpOAuthValidate(...)
Java:       client.beta().vaults().credentials().mcpOAuthValidate(...)
PHP:        $client->beta->vaults->credentials->mcpOAuthValidate(...)
C#:         client.Beta.Vaults.Credentials.McpOAuthValidate(...)
Go:         client.Beta.Vaults.Credentials.MCPOAuthValidate(...)
```